A pair diff compares two requests of a conversation to find edits that break preserved thinking, the Claude API's checking of replayed thinking blocks. It becomes unreliable when each model in a routed conversation has its own system prompt. The diff can then flag a pair that the API accepts, and it can pass a pair that the API rejects. Its result in this case needs to be confirmed against the API itself.